# Worked example: following a Claude Code team onboarding guide through the activity feed

A team lead creates a Claude Code team onboarding guide, edits it once and later deletes it. The Claude Compliance API reports such changes at `GET /v1/compliance/activities` under a single type, `claude_code_team_onboarding_guide_updated`. The records below are trimmed, with the required `actor` left out and placeholders standing in for real values.

```json
[
  {
    "type": "claude_code_team_onboarding_guide_updated",
    "action": "created",
    "guide_short_code": "<short-code>",
    "previous_checksum": null,
    "new_checksum": "<checksum-1>"
  },
  {
    "type": "claude_code_team_onboarding_guide_updated",
    "action": "updated",
    "guide_short_code": "<short-code>",
    "previous_checksum": "<checksum-1>",
    "new_checksum": "<checksum-2>"
  },
  {
    "type": "claude_code_team_onboarding_guide_updated",
    "action": "deleted",
    "guide_short_code": "<short-code>",
    "previous_checksum": "<checksum-2>",
    "new_checksum": null
  }
]
```

**Step 1: read `action`.** The type name ends in "updated" for all three events, so the required `action` tells them apart. Its values are `"created"`, `"updated"`, `"deleted"` and `"unspecified"`.

**Step 2: identify the guide.** Every record has `guide_short_code`, the public URL handle shown in the guide's share link, which makes it the field to group on. `guide_id`, the tagged ID, is optional and can be null. A title isn't available from the record, because `guide_name` is withdrawn and never populated.

**Step 3: compare the checksums.** `previous_checksum` describes the guide content before the change, and `new_checksum` describes it afterwards. In the first record the guide did not exist yet, which makes the earlier checksum null. In the third record the guide was deleted, so the null falls on `new_checksum`. The edit in the middle has content on both sides and shows two checksums.